"Claude with Amazon Bedrock", a Claude Academy course, lists seven modules:

- Course introduction: 1 lesson
- Working with the API: 9 lessons
- Prompt engineering: 6 lessons
- Tool use: 13 lessons
- Retrieval Augmented Generation: 10 lessons
- Model Context Protocol: 12 lessons
- Agents: 7 lessons

The modules teach the integration and deployment of Claude through Amazon Bedrock.